`cache_creation` is an object inside `usage` in a Claude API response that uses prompt caching. It splits the tokens written to the cache by duration: `ephemeral_5m_input_tokens` for 5-minute entries and `ephemeral_1h_input_tokens` for 1-hour entries. The values sum to `cache_creation_input_tokens`, as 148 + 100 = 248 shows here:

```json
{
  "usage": {
    "input_tokens": 2048,
    "cache_read_input_tokens": 1800,
    "cache_creation_input_tokens": 248,
    "output_tokens": 503,
    "cache_creation": {
      "ephemeral_5m_input_tokens": 148,
      "ephemeral_1h_input_tokens": 100
    }
  }
}
```